**We have a big backlog of reports to push through Claude Fable 5.2 and the list price is making finance nervous. Any cheaper way to run the same model?**

Submit the work through the Batch API. Batch requests to Claude Fable 5.2 get a 50% discount, and it applies to input and output alike. The base prices are $8 per million input tokens and $40 per million output tokens, so batched work costs $4 and $20 per million.

For a concrete case, suppose the backlog comes to 10 million input tokens and 1 million output tokens. At base rates that is $80 plus $40, or $120. Run through the Batch API on Claude Fable 5.2, the same volume comes to $40 plus $20, or $60.